In Claude Code, the Shortcut plugin supports three steps that a developer takes with a story, according to the plugin's Claude marketplace listing. The developer can pull up the Shortcut story they are working on and get its suggested branch name. When the work ships, they can move that story to Done.